# How to maintain an MCP server that still depends on roots

In the Model Context Protocol (MCP), roots are the directories and files that a client marks as relevant for a server. The Roots feature is deprecated as of protocol version `2026-07-28`. These steps keep an existing server correct while you replace it.

1. **Check for support first.** A server SHOULD look for the client's `roots` capability before it uses the feature.
2. **Request roots during a client request.** Reply with an `InputRequiredResult`, which asks the client for further input, and put this request in its `inputRequests`:

   ```json
   {
     "method": "roots/list"
   }
   ```
3. **Read the answer from the retry.** The roots arrive in `inputResponses` on the client's retried request. Each has a `file://` `uri` and may have a `name`.
4. **Enforce the boundaries in your own code.** Roots are informational guidance, and the protocol does not force a server to stay within them. Your server SHOULD respect root boundaries and validate every path against the roots it received.
5. **Allow for change.** The server SHOULD cope with roots that become unavailable and SHOULD cache root information appropriately.
6. **Migrate.** Existing implementations SHOULD switch to passing directories or files through tool parameters, resource URIs, or server configuration. A tool that asks for roots only to learn a project folder could accept that folder as a parameter. Keep Roots out of any new server, because new implementations SHOULD NOT adopt it.